A developer building a coding agent for a web shop wants it to keep talking while a four-minute test suite runs. Her agent uses the Anthropic SDK's tool runner, and after she adds the wait tool, the transcript shows this reply to Claude's call:

```
Error: Tool 'wait' not found
```

She is trying to use async tools on the Messages API, where an application answers a slow call at once with a running result (a `tool_result` block with `status: "running"`) and delivers the outcome later. The tool runner doesn't support them. It treats a call to `wait`, the tool Claude uses to pause until a result arrives, as a call to an unknown tool. Her `run_tests` tool function also has no way to return a running result. The fix is to drop the runner, write the tool loop herself and call the Messages API directly.